**How long should I wait before retrying a 503?**

*Claude API, linked billing beta, `overloaded_error`. Safe to resend? How soon?*

Yes, retry with backoff. When the response includes a `retry-after` header, treat its value as the minimum wait. Resending won't charge anyone twice, because the request that failed was neither served nor billed.

The cause depends on who was meant to pay. On a request that bills a customer, the Claude API couldn't confirm whether it can bill that customer. On a request that doesn't bill a customer, the Claude API returns the same 503 `overloaded_error` if it can't read your organization's billing settings. One retry policy covers both cases.